Picking a model before picking a platform is possible for an agent that must keep talking while its tools run, provided the model is one of eleven. They are Claude Haiku 5.5; Claude Sonnet 5, 5.5, and 5.6; Claude Opus 4.8, 5, 5.5, and 5.6; and Claude Fable 5, 5.1, and 5.2. Each is listed on Claude Platform on AWS, the Claude API, and Claude Models on Google Cloud (Anthropic managed) for async tools, the beta feature of Claude Managed Agents that provides this behavior.